**Keeping a local copy of a Claude API file in Java**

A job that needs `file_abc123` stored as `/tmp/output.pdf` has to turn a binary response into a file. With the Anthropic Java SDK, the download is declared as the resource of a try-with-resources block, so the `HttpResponse` is closed when the block ends. Inside the block, the response body is written to the path by the JDK method `Files.copy`.

```java
import com.anthropic.core.http.HttpResponse;
import java.nio.file.Files;
import java.nio.file.Paths;
import java.nio.file.StandardCopyOption;

try (HttpResponse response = client.files().download("file_abc123")) {
    Files.copy(response.body(), Paths.get("/tmp/output.pdf"), StandardCopyOption.REPLACE_EXISTING);
} catch (Exception e) {
    throw new RuntimeException(e);
}
```